Two teams at a sheet-music retailer are merging, and the new lead wants the practice-coach workspace moved onto the other team's encryption key so the old one can be deleted. The workspace is on Claude Platform on AWS and already has a customer-managed encryption key (CMEK), an AWS KMS key owned by the retailer, attached to it.

Neither half of that plan works. Once a key is attached to a workspace, it can't be removed from the workspace and it can't be replaced with a different key. Deleting the old key would be worse than a blocked request: if the key is deleted, Anthropic can't recover the data it protects.

The developer handling the merge should leave the practice-coach workspace on its current key and keep that key in AWS KMS, whichever team ends up owning it.